**What's the recommended way to set up HTTP options on the `anthropic` Python SDK 1.x? I'd rather not take on another import.**

Use the names the SDK re-exports, meaning HTTP classes you import from `anthropic` itself. They are the preferred route whenever they let you drop the HTTP library import entirely:

- `anthropic.Timeout`
- `anthropic.DefaultHttpxClient`
- `anthropic.DefaultAsyncHttpxClient`
- `anthropic.DefaultAioHttpClient`

All four are unchanged from 0.x and already built on `httpx2`, the fork of `httpx` that 1.x uses as its HTTP layer.

```python
from anthropic import Anthropic, DefaultHttpxClient, Timeout

client = Anthropic(
    timeout=Timeout(60.0, connect=5.0),
    http_client=DefaultHttpxClient(proxy="http://proxy.example"),
)
```

If you also need an object outside that list, such as an `HTTPTransport`, take it from `httpx2`.